**Q: Plugins turned on for my claude.ai account keep showing up in my Claude Code terminal. Can I stop that, for all of them or just one?**

Those are synced plugins, and both options exist. Setting `syncClaudeAiPlugins` to `false` stops terminal sessions from downloading and loading the plugins synced from claude.ai for each user's account. It requires Claude Code v2.1.273 or later. Administrators can set it in managed settings, and you can also set it in your own user or local settings.

```json
{ "syncClaudeAiPlugins": false }
```

That key can't turn off a single synced plugin. For one plugin, use `enabledPlugins` with the `@synced` suffix:

```json
{ "enabledPlugins": { "<name>@synced": false } }
```